**Three of us added Claude to a Slack group DM. I figured a DM is a DM, so it must be running on the connectors of whoever is asking. Right?**

That holds for a one-to-one DM with Claude Tag, but a group DM works differently. In a group DM, Claude uses the connections that an admin set for the workspace and the organization. The work is attributed to the agent's own accounts, as it is in a channel, and not to any of the three of you. A group DM is best for shared work among a few people who don't have a channel for it. For a personal task that runs on your own claude.ai connectors and is attributed to you, message Claude one-to-one.